**Stack planning and scenario planning in Robin (Workplace), compared**

The Robin (Workplace) integration connects Claude to Robin, a workplace management platform, and covers desk booking and workplace planning. Workplace planning has two parts, stack planning and scenario planning. Both are for workplace teams with Robin's planning permissions.

| | Stack planning | Scenario planning |
|---|---|---|
| Subject | How a building's desks divide across floors and departments | Seat assignments on a building's floor plan |
| What is produced | Saved stack plans with alternative options | A draft that leaves the live plan untouched |
| How it is checked | Proposed allocations are compared against floor capacity | Users review exactly what would change, including any bookings the draft would cancel |
| Also offered | A visual stack-plan panel | Inviting collaborators to review, then publishing when ready |

The difference is one of level. A stack plan deals with floors and departments, and it lets a team keep alternatives and measure proposed allocations against what a floor can hold. A scenario draft deals with who is assigned to which seat, and it stays separate from the live plan until the team publishes it.

Among the integration's planning tools are the following:

```
graphql-mcp-server-create-stack-plan
graphql-mcp-server-add-stack-plan-variation
graphql-mcp-server-discard-stack-plan
graphql-mcp-server-create-allocation
graphql-mcp-server-create-building-draft
graphql-mcp-server-assign-people
graphql-mcp-server-get-draft-assignments
```